**Q: We're on a Legacy Zero Data Retention arrangement, and I can't select the Enterprise Frontier Safeguards card on our existing workspace. What's the path?**

That's expected: the Claude Console doesn't allow the card for an existing **Legacy ZDR** workspace. On Claude Platform on AWS, Enterprise Frontier Safeguards (in beta) needs a new workspace, with the bucket ready first:

1. Add your bucket and confirm that it passes **Test setup**.
2. Create the workspace on the Workspaces page, selecting the **Enterprise Frontier Safeguards** card and choosing your bucket under both storage settings.
3. If you want your own key, create and register it, then attach it on the workspace's Data retention page.
4. Check your setup.

Contact your Anthropic account team if the card or bucket isn't selectable, or if workspace creation doesn't finish.